If a Claude Sonnet 5.6 request runs out of output room before any answer arrives, thinking has used up the token limit. This is especially likely at `max` effort, the highest setting of the Claude API's effort parameter. There are two remedies: choose a lower effort level, or allow more output, as much as 128,000 tokens, and stream the response if the allowance is large. The limit in question is `max_tokens`, written `MaxTokens` in C# and Go and `maxTokens` in Java and PHP.